Customers of a laundromat chain see "available" on machines that are still running, and the developer cannot tell whether the web page or the server is at fault. He wants one agent to inspect both codebases side by side, each in a predictable folder.

GitHub access in Claude Managed Agents (beta) handles this with two entries in the session's `resources` array. In Python:

```python
resources = [
    {
        "type": "github_repository",
        "url": "https://github.com/org/frontend",
        "mount_path": "/workspace/frontend",
        "authorization_token": "ghp_your_github_token",
    },
    {
        "type": "github_repository",
        "url": "https://github.com/org/backend",
        "mount_path": "/workspace/backend",
        "authorization_token": "ghp_your_github_token",
    },
]
```

Here `https://github.com/org/frontend` is cloned to `/workspace/frontend` and `https://github.com/org/backend` to `/workspace/backend`. Each entry sets its own `authorization_token`, the GitHub token used to clone that repository and push to it. Without a token, a private repository fails to clone after the session is created. He should use fine-grained personal access tokens with the minimum required permissions.